**What text do I put in the `wait` result?**

*Chatty question, sorry. My loop handles async tools on the Claude Messages API, Claude has called `wait`, and my deploy check just came back. Do I paste the whole report into the answer to `wait`?*

Keep that answer short. It is a `tool_result` that points at the wait call's ID and holds a brief note. The report belongs in its own `tool_result`, under the ID of the slow call that produced it. Here `toolu_02` is the wait call and `toolu_01` is a test run:

```json
{ "role": "user", "content": [
  { "type": "tool_result", "tool_use_id": "toolu_02", "content": "A result arrived." },
  { "type": "tool_result", "tool_use_id": "toolu_01", "content": "227 passed, 1 failed: test_login" }
] }
```

Async tools require Claude Opus 4.8 or newer and no beta header.